`label_id` is the required field of each Microsoft Purview label entry in the Compliance API's `purview_sensitivity_labels`, and it is a lowercase GUID. The optional `entra_tenant_id` is the lowercase GUID of the Microsoft Entra tenant the label belongs to, null or absent when the file does not name exactly one tenant or names a non-GUID. `has_protection` reports whether the file says the label encrypts it. `set_at` is when the file says the label was applied, in UTC and whole seconds.